**Connected** is the status to look for when verifying Claude Tag's GitHub access. The GitHub organization should show it in the **GitHub** section at claude.ai/admin-settings/source-control, which is the **Organization settings > Git providers** page; it means the account is linked to the Claude organization. For an end-to-end check that goes beyond the status, open a draft pull request from a test channel.